`input_type`, a parameter of Voyage AI's embedding models, takes effect by adding a special prompt to the front of the text before it is embedded. With `input_type="query"`, that prompt is `"Represent the query for retrieving supporting documents: "`. With `input_type="document"`, it is `"Represent the document for retrieval: "`. A query such as "When is Apple's conference call scheduled?" is therefore embedded as "Represent the query for retrieving supporting documents: When is Apple's conference call scheduled?"